A front-end engineer at a travel company is building the screen that shows multi-day trip plans. He needs to know what the agent will send, and whether his team's own day-by-day component can take over.

The `planning-goals` skill in Anthropic's commerce-agents shopping agent shows plans through the `present_plan` tool. Each step has a short label, one line of detail and that step's items, with Claude's pick placed first where there is a choice. The exception is the framing turn, used when the steps are still in doubt, which carries no items. If the deployment registers a presentation tool built for this plan's shape, as his itinerary component could be, Claude uses that tool in place of `present_plan`, and the same rules still apply to it.